**Q: We set up an S3 mount and a file copy for our agent's sandbox (Managed Agents, Amazon Bedrock), and now the events show `s3_not_found_error` and none of the tools are doing anything. Are those two things related?**

Yes. In the beta Claude Managed Agents API on Amazon Bedrock, `s3_not_found_error` is reported in a `session.error` event when something you pointed to in S3 does not exist. For a mount, the missing thing is the bucket. For a copy, it is the object. The idle tools follow from that, because no tool runs in the sandbox until the sandbox starts successfully. Check that the mount's bucket and the copied object both exist. The error also carries `message`, `path` (a string or null) and `retry_status` fields.